Scaffolding a commerce agent against your own systems is the job of a Claude Code plugin, and the design it reproduces already exists as working code on three runtimes: Claude Managed Agents, the Claude Agent SDK, and the Messages API. Every runtime has both a merchant agent for store operators and a shopping agent for customers. The plugin and these implementations ship together in Claude for commerce, an open-source reference blueprint to fork and adapt.